**When I ask Claude to collect my wallet data through the TRES Finance plugin, what actually happens, step by step?**

The worked examples in the `tres-data-collection-commit` skill, part of the TRES Finance plugin in the anthropics/claude-plugins-community GitHub repository, show Claude following one fixed order. It first runs `get_viewer` to identify your org. Next it asks whether you want full data collection (transactions plus balances) or balances only. After that it asks whether to target all wallets or specific ones. It then shows a summary of the planned run and waits for your confirmation. Only once you agree does it run `triggerCommit`, the mutation that starts a "Commit" (the Tres Finance term for on-chain data collection), and report the result.